**Deciding whether a round's score counts**

Suppose a hill-climbing round for a Claude-powered app shows far more timeouts or retries than the baseline did, or many mismatches in the model that was served. A score produced under such grossly different error conditions does not belong beside the others in the history, so the round is voided and run again. In the `/claude-api hillclimb` workflow, the per-round evidence for making that call is kept in `errors.jsonl`.